Does the request put `claude_project_id` or a project tag in `group_by[]`? If so, a Claude Platform usage or cost report is held to caps on its range and on its number of grouped tags, and exceeding a cap yields a `400` error. If projects or project tags appear only as filters, those caps don't apply. They are the Usage and Cost Analytics API's limits on grouping by project or project tag (beta, `analytics-usage-cost-2026-08-24`), distinct from the `tags.claude_apps` grouping limits for reports with chat and session tags.